To control which pages Claude Tag opens with its fetch tool in an Anthropic-hosted environment, the place to look is the environment's network access setting. That same setting governs plain HTTP requests and some package installs. Adding an allow or block rule to a Bundle changes nothing for these requests. Such rules, called domain entries in the beta Claude Tag API for Claude Enterprise organizations only, take effect solely on requests that pass through Agent Proxy.